The Display & Video 360 by Markifact plugin holds its changes for the user's sign-off, according to its listing in the Claude marketplace. The listing's words are: "Every change waits for your approval." The plugin works on Display & Video 360 (DV360) from within Claude, where it builds campaigns, insertion orders and line items and manages settings such as budgets and pacing, and the statement makes no exception for any type of change.